`bedrock-mantle`, the Amazon Bedrock endpoint that serves Claude through the Messages API, does not support the Files API, URL sources for images and documents, Agent Skills, or the MCP connector. The first two are input sources, and the last two are agent infrastructure. Code written for the Claude API that uses any of the four cannot keep using them after it moves to Claude in Amazon Bedrock.